**Tool checks and added folders for the `/diff` pane**

Three tools, `Read`, `Grep` and `Glob`, are checked by the plugin behind Claude Code's `/diff` pane, and the call it uses is `$.tool.check`. The same plugin also needs the added folders, held in the engine's `rules`, and obtains them with `$.state.get`. That plugin is the `diff` mod. In its pane, files under a `Read` deny rule are left out and counted as read-denied.